**Q: I turned telemetry off in VS Code itself. Does the Claude Code extension respect that, or is it a separate thing?**

It follows VS Code's setting, starting with Claude Code 2.1.311 (October 26, 2026). That release changed the VS Code extension so that, while VS Code's telemetry setting is off, the Claude Code sessions it starts have the `DISABLE_TELEMETRY` variable set. Three things follow for those sessions: no usage metrics are sent, no error reports are sent, and no feature flags are fetched. The last one is easy to overlook, since it concerns what the session retrieves and not what it reports. The behavior applies to sessions that the extension starts during the time VS Code's telemetry is switched off.